An events coordinator at a conference company reuses the same confirmation message every season. This year she has to fix the venue in one saved layout, retire an old one, add a new one for speakers, and then get a message out. She wants to know which actions her assistant has available.

The Mailtrap plugin for Claude, an MCP (Model Context Protocol) server that gives AI assistants email abilities, has four tools for email templates and one for sending:

```
create-template
list-templates
update-template
delete-template
send-email
```

`list-templates` shows what she has saved, `update-template` changes the one with the wrong venue, `delete-template` removes the retired one, and `create-template` adds the speaker version. When a message is ready to go out, `send-email` is the Mailtrap tool that sends it.